Under the heading of people data, the Windmill HR connector for Claude works with the people records held in Windmill. It can query employees and update them, manage groups, and invite members to the workspace. As with the connector's other features, what a given user can reach or change respects that user's Windmill role and permissions.